The default for an omitted `thinking` parameter (`Thinking` in C# and Go) is off for every Claude model outside two groups: Claude 5 and later models, and Claude Mythos Preview. Those two groups think by default. A separate question is whether thinking can be switched off at all. That depends on the model, as does the set of effort levels at which turning it off is allowed, so developers using the Claude API should check it for their particular model.